**Do I set the MIME type for an encoded PDF?**

*Invoice already base64-encoded in `invoiceBase64`. Claude API, C#. Which fields are mandatory: media type, source type?*

You set neither of those. `Base64PdfSource` in the Claude C# SDK assigns `MediaType = "application/pdf"` and `Type = "base64"` automatically, which leaves `Data` for you to fill. Wrap the source in a `DocumentBlockParam`, then place it in the user message's content list together with a text block that says what to do:

```csharp
new UserMessageParam {
    Content = new List<ContentBlockParam> {
        new DocumentBlockParam { Source = new Base64PdfSource { Data = invoiceBase64 } },
        new TextBlockParam { Text = "List the line items in this invoice" },
    },
}
```

That `UserMessageParam` then goes into the request's `Messages`.